**Getting a specific JSON shape from the model**

When an application needs output in a particular JSON structure, one option in the Claude API is to describe that structure as the `input_schema` of a tool definition, which sets the shape of the `input` in the model's `tool_use` content blocks. The same mechanism supports workflows where the application runs client-side functions on the model's behalf. Both uses rely on one feature, tools, which a request declares in its `tools` array.